**Offline on a train with the `anthropic` crate already downloaded. How can I find out how to set up a cloud platform client for Claude?**

Read the crate's own source, which Cargo keeps under `~/.cargo/registry/src/` once the crate is installed. In the Claude API Rust SDK (beta), every supported cloud platform has two things: a Cargo feature that you enable, and a client of its own in `anthropic::platforms`. The setup for each one is shown at `src/platforms/<module>/mod.rs`, where `<module>` is the platform's module name. Amazon Bedrock is one example: you enable it with `cargo add anthropic --features bedrock`, and one of its modules is `anthropic::platforms::bedrock_mantle`. Whichever platform you pick, start from its `Client::from_env()` or `ClientBuilder::from_env()` to pick up the default AWS or Google credentials.